Stephen Chau, co-founder of the visual AI workspace Cove, highlighted the importance of Claude's tone when discussing why Cove chose Claude. "We think of Cove as your AI thought partner," he said. "In considering the best collaborative partnerships you've had, the tonality is a big part." The Claude models that Cove used were Claude 3.5 Sonnet and Claude 3 Haiku.